**Gaps to close in Claude Code's HIPAA sample denies**

A developer who has relocated `XDG_CONFIG_HOME`, sets npm's `npm_config_` variables, or uses pointer variables such as `NPM_CONFIG_USERCONFIG` or `NETRC` is working with names that one sample Claude Code configuration doesn't cover as shipped. The organization has to add the spellings in use among its developers, because the denies match only exact names. The sample is the HIPAA settings example in the anthropics/claude-code repository.